**Our messages keep landing in spam. I figured the Resend plugin for Claude only helps with calling the sending API, so it's no use for this, right?**

That's mistaken. The Resend plugin in the Claude plugin marketplace includes a skill called `email-best-practices`, and emails going to spam is one of the situations it is meant for. The same skill applies to high bounce rates and to setting up SPF/DKIM/DMARC authentication. It also covers building email features in general, implementing email capture, and ensuring compliance with CAN-SPAM, GDPR and CASL. Work with the Resend email API belongs to a separate skill in the plugin, named `resend`, so for a spam problem `email-best-practices` is the relevant one.